Prefill replacements on Claude Sonnet 5.6 are chosen by asking what each prefill was for. The model returns a 400 error for a prefill (an assistant turn that you place last), so use these instead:

* **Output format:** structured outputs, with schema keywords and response handling updated. Tools with enum fields are an alternative for classification.
* **Preambles:** a system prompt that asks for a direct answer.
* **Unwanted refusals:** clear instructions in the user message, which are usually enough.
* **Context reminders:** text in the user turn.